**Where exported data goes and what gets installed**

Exported files land in a fresh temp folder located outside the repository, and the command that created them removes them when it finishes. No new hooks or MCP servers arrive with the install. Instead, certain commands can read through what is already present, for example `git`, the `gh` CLI or connectors, and their instructions have them ask before doing so. This describes the footprint of Champion Kit, the `champion-kit` plugin for Claude Code.